During an on-call shift, Dmitri sees that his Python fetcher counted 20 failures, but it kept no record of which endpoints failed or why. Only the successful responses were stored.

Claude flagged this same logic error in the Claude Cookbook recipe "Memory & context management with Claude Sonnet 4.6" (published May 22, 2025), a demo of code review with Claude's memory tool (persistent notes kept in files). Its fixed async client returns successes and errors alike as `FetchResult` dataclass objects, so every result is captured and has the same structure:

```python
@dataclass
class FetchResult:
    endpoint: str
    status: int = 0
    data: Any = None
    error: str = None

    @property
    def is_success(self) -> bool:
        return self.error is None
```

The caller then splits the list with `r.is_success`, and the details of each failure remain available through `endpoint` and `error`:

```python
successes = [r for r in results if r.is_success]
errors = [r for r in results if not r.is_success]
```